Running low on weekly usage on the Claude Ultra plan does not always mean waiting. Ultra provides 10 times the Pro plan's usage every week, and a subscriber may be able to restore the weekly limits to full. The means of doing so is called a limit reset, and it is available if the subscriber holds one.